**Using a cluster-reachable MCP server from a Managed Agent or the Messages API**

A developer may have an MCP (Model Context Protocol) server reachable from a Kubernetes cluster and want to use it in a Managed Agent session, in a Messages API request, or in both. Claude Platform's MCP tunnels, a research preview feature, serve either case. After the tunnel stack is deployed with Anthropic's Helm chart, the developer attaches the upstream server by its tunnel address. For a route named `echo` whose server listens at `/mcp`, that address is:

```
https://echo.<your-tunnel-domain>/mcp
```

Route names are the keys defined under `gateway.config.routes`.